**Q: We added the whole `.claude/` folder to our ignore list because it looked like tool clutter. That's the right call for Claude Code, yes?**

Not for most of it. The project's `.claude/` directory contains Claude Code's project settings, rules, skills, subagents and other configuration. If your project uses git, commit most of those files so that everyone on the team shares the same setup. The exception is personal files. `.claude/settings.local.json`, which holds one person's own settings for the project, is the main example, and files like it should stay out of your commits. Ignoring the whole directory means your teammates never receive the shared rules, skills or subagent definitions that you put there.